Even the account administrator at a drone-mapping startup cannot remove old versions from one folder, although other folders emptied without trouble. The startup is retiring the Amazon S3 bucket that it held for Claude's Enterprise Frontier Safeguards (EFS), and the CloudFormation stack is already deleted.

The bucket policy is retained when the stack is deleted, and it still contains this statement:

```yaml
- Sid: NobodyHardDeletesSlabVersions
  Effect: Deny
  Principal: "*"
  Action: s3:DeleteObjectVersion
  Resource:
    - Fn::Sub: "${RetentionBucket.Arn}/slab/*"
    - Fn::Sub: "${RetentionBucket.Arn}/safeguards-data/slab/*"
```

While it stands, no request from any principal can permanently delete a version under `slab/` or `safeguards-data/slab/`. Lifecycle rules are the exception and still remove versions. To empty the bucket, the administrator removes `NobodyHardDeletesSlabVersions` first. On a bucket that is still in use for EFS, the policy must not be edited.